**Modes in an agent harness under preserved thinking**

A mode, such as plan or read-only, changes which tools and instructions an agent built on the Claude API works with. Implementing it by swapping the tool list or the system prompt in place breaks preserved thinking, the check on models like Claude Haiku 5.5 that binds each `thinking` block to the `system` prompt, `tools` and messages behind it. The append-only implementation leaves both untouched: `tool_removal` withdraws tools, `tool_addition` offers them again, and the mode's instructions arrive as an appended message.